**Turning an SSE stream into a request/response call over MCP**

Bridging a server-sent events (SSE) stream to a request/response call takes one dedicated tool, and in Anthropic's TypeScript MCP server for Claude Managed Agents (`managed-agents/mcp-server-typescript` in claude-quickstarts) that tool is `wait_for_idle`. It is the only one of the server's nine tools that acts as a shim; the other eight each map directly onto a Managed Agents endpoint. A client can reach the tools over stdio or over HTTP, and identical handlers answer in either case.